**Decision guide: removing or stopping claude.ai skills in Claude Code**

Synced skills are the skills that Claude Code downloads from a claude.ai account. The right control for stopping them depends on how wide the change should be.

| Goal | Control | Who uses it |
| :- | :- | :- |
| Drop one skill | Turn it off in the skills settings on claude.ai | The user |
| Stop downloads in one machine's terminal sessions | `syncClaudeAiSkills` set to `false` in user settings | The user |
| Apply that key by policy | `syncClaudeAiSkills` set to `false` in managed settings | The organization |
| Stop syncing for everyone | Turn off **Plugins and skills** on claude.ai | The organization |

**One skill.** The per-skill switch works for most skills, but some of Anthropic's, such as `pdf` and `xlsx`, always sync.

**One machine.** Add the key to Claude Code user settings:

```json
{
  "syncClaudeAiSkills": false
}
```

**Everyone.** Once an organization turns off **Plugins and skills**, skills that were already downloaded stop loading and move to a `.trash/` folder. The files can be recovered from there until Claude Code deletes them.

**An option to avoid.** Editing files under `~/.claude/skills/synced/` is not a reliable way to alter a skill. Claude Code downloads synced skills and never uploads them, so the edit is not saved to the account, and a later sync can overwrite or remove it. A skill that needs different content should be updated on claude.ai, and the next sync downloads the new version.